**Why server-managed settings can't steer a first Claude Code login**

A developer's first login to Claude Code happens before any server-managed settings arrive, since those are delivered only once the developer has authenticated into the organization. A policy meant to redirect that first login therefore has to reach the machine another way, through device management tooling. If the organization uses claude.ai to distribute server-managed settings too, the same policy is repeated there for as long as any client is older than v2.1.299. The policy consists of two keys, `forceLoginOrgUUID` and `forceLoginMethod`.